# Before and After: A Worker Prompt That Produces Live Text

A team building on Claude Managed Agents (beta) wanted its interface to show a summarizer subagent's text as the model generated it. The client was already correct. It opened the subagent's own thread stream with the preview opt-in, using the same `event_deltas[]` parameter that the session-level stream takes:

```
GET /v1/sessions/{sid}/threads/{tid}/stream?event_deltas%5B%5D=agent.message
```

That is the right connection, since previews are thread-scoped. The session-level stream previews only the primary thread, where the coordinator agent runs, and never relays a child's deltas. Even so, the panel stayed empty.

**Before** (Python SDK):

```python
worker = client.beta.agents.create(
    name="Summarizer",
    model="claude-sonnet-5-6",
    system="Summarize the assigned file and report the summary to the coordinator.",
)
```

This prompt asks for nothing except a report. A subagent's reply to its coordinator is delivered as `agent.thread_message_sent`, which is never previewed. Only plain assistant text streams as deltas.

**After:**

```python
worker = client.beta.agents.create(
    name="Summarizer",
    model="claude-sonnet-5-6",
    system=(
        "Summarize the assigned file. First write the summary as a plain "
        "assistant message in your own thread. Only after that, report it "
        "to the coordinator."
    ),
)
```

The order is the fix: a plain message comes first and the report second. The plain message is the part that can be previewed, and the coordinator still gets its report.

On the client, the team kept two rules for reading previews. Every open connection has its own accumulator for assembling deltas, so five summarizers watched at once need five accumulators. Each read loop exits when `session.thread_status_idle` arrives on its thread stream.